Being required does not guarantee that a field shows up in a request built with the Anthropic Go SDK. A map, a slice, a string enum such as `Model`, or a struct that still holds its zero value is dropped from what the Claude API receives, required or not. `time.Time` is the one struct type outside this rule. These fields behave this way because their struct tag is `omitzero`.

```go
p := anthropic.ExampleParams{ // illustrative type
	ID:     "id_xxx",
	Origin: anthropic.Origin{}, // zero-value struct, not serialized
}
```